**If I run portfolio-check in Whatagraph Marketing across my whole client list, it'll go ahead and fix the problem accounts for me, won't it?**

It won't, because portfolio-check is read-only. Within the Whatagraph Marketing plugin for Claude, it is a health sweep that goes across every client and ad account in Whatagraph in one pass. What you get back is a single table, with the accounts that need attention listed first. The sweep tells you where to look and leaves the accounts unchanged. It is meant for users who manage several clients, which matches running it over a whole client list as you describe.